A board-game design helper drafts rules in its first reply, and designers then ask for tweaks. The Python backend has to carry the stronger model's earlier guidance into each tweak.

With Claude's advisor tool (beta), an executor model consults an advisor model, and the guidance lives in `advisor_tool_result` blocks. Those blocks must return to the Messages API verbatim, so append the entire `response.content` and not only its text:

```python
import anthropic

client = anthropic.Anthropic()
tools = [{"type": "advisor_20260301", "name": "advisor", "model": "claude-opus-5-6"}]
messages = [{"role": "user", "content": "Draft rules for a tile-laying harbor game."}]

response = client.beta.messages.create(
    model="claude-sonnet-5",
    max_tokens=16000,
    betas=["advisor-tool-2026-03-01"],
    tools=tools,
    messages=messages,
)

messages.append({"role": "assistant", "content": response.content})
messages.append({"role": "user", "content": "Add a two-player variant."})

response = client.beta.messages.create(
    model="claude-sonnet-5",
    max_tokens=16000,
    betas=["advisor-tool-2026-03-01"],
    tools=tools,
    messages=messages,
)
```

The order is assistant content first, then the new user message. The follow-up call repeats the beta header and passes the same `tools` list.